An admin on a Claude Team or Enterprise plan may want members to share chats only with specific people and groups. Doing so removes the choice of "Anyone at [your organization]" under General access, which normally opens a chat to every signed-in member holding the link. Existing organization-wide chats are affected too: they open just for the people and groups they were shared with, for as long as the restriction lasts. The admin gets this behavior by turning off Share chats with everyone in your organization, a setting that starts out on.